**Q: I've been poking around the chief of staff agent in claude-cookbooks, and I think the `budget-impact` command is supposed to give an actual recommendation, not just lay out the finances and leave the call open. Have I got that right?**

Yes. The `budget-impact` slash command, which belongs to the chief of staff agent example among the Claude Agent SDK recipes in anthropics/claude-cookbooks, closes its prompt with this line: "Format the response with clear sections and specific numbers. Include a final recommendation."

That gives Claude three instructions about the output. The response should be organized into clear sections, it should state specific numbers, and it should include a final recommendation alongside the analysis of the decision's financial impact.